Seven platform entries share a single status, stable, for the feature that makes Claude's responses follow a schema. The list includes Amazon Bedrock, Amazon Bedrock (bedrock-runtime) and Claude Platform on AWS. Claude Models on Google Cloud appears twice, once as Anthropic managed and once as Google managed. Microsoft Foundry and the Claude API complete the set. The feature in question is structured outputs.